**Is there partial work to undo after a rejected turn?**

An agent loop on the Claude Messages API may send a turn with the `thread` field and receive a 400 or 404 in place of a message. If the rejection is one of the thread errors, the model never started, zero tokens were used, and the conversation on the server looks as it did before the request. In the message threads beta (header `message-threads-2026-08-12`), that holds for `thread_unsupported_request`, `thread_continue_in_flight`, `thread_already_continued`, `thread_fingerprint_mismatch` and `thread_not_found`.